**The teammate test for a Claude Code prompt**

A way to check a Claude Code prompt is to imagine handing it to a teammate and asking whether they would know exactly what is wanted. Where they would not, their likely questions and requests for clarification should be answered up front, inside the prompt. Anthropic also holds that structure, contents and order are critical to getting optimal results from any AI agent. Its guide on scaling agentic coding sums up the check as "Treat Claude like an engineer."